**Test logs are just logs, right? I was going to drop stdout from my slow job verbatim into the `tool_result` for Claude.**

Treat that output as untrusted text. When you send the late result of an async tool call on the Claude Messages API (a call first answered with `status: "running"`), label where the text came from and escape its angle brackets. In Python:

```python
content = f"Output of the tests of {package}:\n" + output.replace("<", "&lt;").replace(">", "&gt;")
```

The same applies on the failure path: if an error message quotes the job's output, label and escape it there too.

Inputs need care as well. If the tool is risky, check its approval and the values in the call against your own records before you start the background work, for example before `executor.submit`.